Eight tools make up the Claude marketplace plugin for browsing existing Motion chats, messages, job status and saved video exports. Five of them have "chat" in the name: `list_chats`, `get_chat`, `list_chat_messages`, `list_chat_exports` and `get_chat_export`. Two more mention status, namely `job_status` and `get_session_status`. The remaining tool is `get_motion_features`. The plugin that provides this set is listed on claude.com under the name Motion.